Kenji, a biology postgraduate who codes his analyses at night, applies a background scene in Claude Code desktop and finds that it looks wrong against his dark window.

Every theme in Anthropic's Theme examples plugin is made for either a light or a dark window. The `/custom-theme` card, the `/custom-theme list` output and the answer to applying a theme all say which. Eight of the twenty themes come in both kinds, and each of those names its twin.

Whether the window changes to follow a theme's kind is up to the app and depends on its version. Where the window keeps the user's own setting, Kenji has two ways forward. He can pick a theme made for a dark window, such as the twin if his scene has one, or he can change the setting under Settings, General, Appearance.